**Parsing plugin eval results in a CI script**

A CI script that gates a Claude Code plugin on its eval results needs structured data, and it should tolerate unfamiliar fields, because newer Claude Code versions may add some. Have the script skip whatever it doesn't know. The data comes from one document marked `schemaVersion: 1`, which `claude plugin eval` offers in two places: the output of `--json`, and the file `aggregate-result.json`.